**Which toggles does the model ever hear about?**

Only the state that holds when the user next speaks matters in Anthropic's orchestration mode example (Claude API, Python SDK). Consider an agent whose fan-out mode was announced on an earlier turn:

```python
agent.set_mode(False)
agent.set_mode(True)
```

The first call marks an exit as pending, the second cancels it, and `claude-opus-5-6` receives no word that the mode was off. A new agent switched off before its first turn likewise queues no `MODE_EXIT`, since nothing had been announced. Neither sequence sends a request: `ModeAgent.set_mode()` edits state, and any notice waits for the following user turn as a mid-conversation system message, where model and platform allow those.